**Troubleshooting a chief of staff agent (Claude Agent SDK, Python)**

These entries follow the Claude Cookbook chief of staff project, which runs `claude-opus-5-5`.

**A slash command is not expanded.** Custom slash commands are prompt templates stored in `.claude/commands/`. When `setting_sources` is set in `ClaudeAgentOptions`, they load only if the list includes `"project"`. A working setup creates `ClaudeSDKClient(options=ClaudeAgentOptions(model="claude-opus-5-5", cwd="chief_of_staff_agent", setting_sources=["project"]))` and sends the command with `await agent.query("/slash-command-test this is a test")`.

**A hook script exists but never runs.** A hook, which is a script that runs automatically on an event such as a tool call, has two halves. The file in `.claude/hooks/` describes only the behavior, and the trigger is declared in `.claude/settings.local.json`. Confirm that the trigger is configured, then confirm that `"local"` is among the setting sources.

**A setting seems to be ignored.** Match the file to its source name. `"user"` loads `~/.claude/settings.json`, the global user settings. `"local"` loads the gitignored `.claude/settings.local.json`. `"project"` loads `.claude/settings.json`, which is under version control and shared with the team.

**A saved plan file is empty.** With `permission_mode="plan"`, the project pulls the plan out of `<plan>` and `</plan>` tags using a regular expression, which also matches empty or trivial content. Add a length test after the match:

```python
match = re.search(r'<plan>(.*?)</plan>', text, re.DOTALL)
if match:
    extracted = match.group(1).strip()
    if len(extracted) > 200:
        return extracted
return None
```

Tagged text of 200 characters or fewer now yields `None` rather than a plan.